A contractor building a Windows desktop app that joins Zoom meetings has checked his include order, linker settings and credentials, and he has looked up his error code. The app still misbehaves, and he wants to know what is left to try.

The partner-built Zoom plugin for Claude, in the GitHub repository anthropics/knowledge-work-plugins, covers this case. Its Windows Meeting SDK "Common Issues & Troubleshooting Checklist" closes with five fallback steps under "Still Having Issues?":

1. Check the SDK logs in `%APPDATA%\Zoom\logs\`.
2. Enable debug output by adding `std::cout` to all callbacks.
3. Verify the SDK version, since different versions have different requirements.
4. Review a working example, the complete code in the Authentication Pattern document.
5. Check the Zoom Developer Forums at https://devforum.zoom.us/.

These steps are for problems that remain after the checklist's specific build and runtime fixes.